**Decision guide: write it, read it, or get help in the Research Desk workshop**

Anthropic's Research Desk workshop for Claude Managed Agents (`research-desk/` in anthropics/cwc-workshops) is build-it-yourself. Key parts are numbered `TODO(workshop-N)` stubs, and an act begins by filling in the stubs it needs and then running it. These questions settle what to do next.

**Does the current act need code?**
- Act 1, Say hello: TODOs 1 and 2.
- Act 2, Staff the desk: TODOs 3 and 4, both in `src/lib/provision.ts`.
- Act 3, One company, done properly: TODO 5 in `src/lib/analysis.ts` and TODO 6 in `src/lib/sessions.ts`.
- Act 4, The desk's training manual: no TODO; edit the skill and publish a version.
- Act 5, Talk to the head of research: TODO 7 in `src/lib/orchestrator.ts`.
- Act 6, The standing desk: no TODO.

**Is it unclear what a stub wants?** Read its comment, which spells out the shape to write. Knowing the lesson helps too. In Act 3, TODO 5 attaches the shared memory store as an analyst session is created, since memory is a mounted resource with instructions. TODO 6 implements the `user.define_outcome` kickoff event, which describes "done" and a rubric so that the platform can grade.

**Are you looking for the fan-out stub?** None exists. The bounded fan-out in `analyzeMany` comes finished, because the Scorecards tab depends on it from Act 3 onward.

**Are you working in Claude Code?** Type `/workshop` for the bundled coach, which makes or guides each change and explains it.

**Are you truly stuck?** Compare your file with its finished version in `solutions/`, or copy that version over it.